**SEP-2567's reply on carrying identifiers and compaction**

SEP-2567 (created 2026-03-11), which replaces Model Context Protocol (MCP) sessions with explicit IDs, argues that carrying opaque identifiers is routine for models. It cites file paths, URLs, commit hashes, PR numbers and UUIDs returned from prior tool calls, and holds that the models current when it was written, which it does not name by version, do this reliably. It concedes that compaction is harder but sees it as affecting any long-horizon state: dropping live tool-call results also loses what a session-scoped cart contains.